**We paired one workspace in our Slack Enterprise Grid using the code that starts with `workspace_`. Whose bill does that land on, and whose settings apply?**

The Claude organization that paired it. Claude Tag is the feature that lets `@Claude` run in Slack, and a pairing links a Slack workspace or a whole Grid to one Claude organization. When a Slack Org Owner or Org Admin sends `@Claude connect` in a Grid workspace, Claude replies with an `enterprise_` code and a `workspace_` code. The `workspace_` code pairs only the workspace where the message was sent. That pairing determines which Claude organization's settings and billing govern Claude Tag in the channels of that workspace.